**Checks before using `capabilities.extensions` on MCP `2025-11-25` or earlier**

The `capabilities.extensions` field advertises extension support during the `initialize` handshake on Model Context Protocol (MCP) version `2025-11-25` and earlier. A developer who relies on it should verify two things. The first is that the SDK in use can both send and receive the field. The second is that the extension itself supports the protocol version that client and server negotiated.